SEP-2133, the Final Model Context Protocol extensions proposal created 2025-01-21, sets two labeling rules for experimental extensions, which are MCP extensions still in incubation and not officially accepted. First, the repository MUST clearly state its experimental, non-official status, for example in the README, so that nobody confuses it with an official extension. Second, any package published from the experimental extension MUST carry a name that makes its experimental status clear.